An engineer at a small nonprofit designs cheap lab equipment for schools and has been asked how the team will count success. He would like some worked models before inventing a measure.

The Optimization Function Selection reference in the scientific-problem-selection skill of Anthropic's bio-research plugin supplies four examples of custom impact metrics, meant for cases where the standard frameworks don't fit:

- **Frugal science:** how many children in low/middle-income countries gain access to microscopy.
- **Neglected disease:** quality-adjusted life years saved per $100 invested.
- **Sustainability:** tons of CO₂ equivalent prevented × cost-effectiveness.
- **Equity:** reduction in a disparity metric × number of people affected.

The frugal science example is closest to his work, since it counts children reached. A colleague working to narrow a gap between groups would look to the equity example, which multiplies the size of the reduction by how many people it touches.